Before any quoting work begins, the plant's profile and any rate have to be located. In Claude for Manufacturing that is done with a shared script, run from the task's own folder rather than by changing directory into the plugin with `cd`:

```
python3 -I <this skill's folder>/../../shared/scripts/plant_setup.py find
```

After its `setup_page_first` step is done, the profile is read from `profile_path` and any rate from `rates_path`. This is the first instruction for inputs in the `rfq-to-quote` skill.